A freelance developer has been asked to build a question-answering tool over a client's product manuals with LlamaIndex in Python. The client wants Claude to write the answers, and the developer needs to know which class to import and which model string to type.

LlamaIndex has an `Anthropic` class in `llama_index.llms.anthropic`. The Claude Cookbook recipe for `SubQuestionQueryEngine`, published March 1, 2024, uses it to create the LLM like this:

```python
from llama_index.llms.anthropic import Anthropic
llm = Anthropic(model="claude-opus-5-5")
```

The string `claude-opus-5-5` selects Claude Opus 5.5. Beforehand, the recipe installs `llama-index-llms-anthropic` alongside `llama-index` and sets the `ANTHROPIC_API_KEY` environment variable. Afterward, it registers the model by importing `Settings` from `llama_index.core` and assigning `Settings.llm = llm`.